A stdio MCP server used with Claude Code may need the project's directory, and so may an LSP server that comes from a plugin. Neither needs a hook to pass the path along, because Claude Code puts it in the environment of both server types. The variable to read is `CLAUDE_PROJECT_DIR`, the same name that Claude Code hooks write as `${CLAUDE_PROJECT_DIR}` to reference the directory where the session started.